**There's a `kms:*` line in the CMEK sample policy for Claude Platform on AWS and it makes me nervous. Is that handing Anthropic full control?**

That grant goes to your own AWS account, not to the Anthropic service principal. It is the `AccountRootAdmin` statement of the sample customer-managed encryption key (CMEK) policy, and it has no condition:

```json
{
  "Sid": "AccountRootAdmin",
  "Effect": "Allow",
  "Principal": {
    "AWS": "arn:aws:iam::<AWS_ACCOUNT_ID>:root"
  },
  "Action": "kms:*",
  "Resource": "*"
}
```

Substitute the ID of the AWS account hosting your organization for `<AWS_ACCOUNT_ID>`, here and everywhere else the placeholder appears. The service principal `aws-external-anthropic.amazonaws.com` gets its access from two other statements, which allow four KMS actions under conditions.